Q: I assumed Serval just sits there until an employee asks for something. Does it do anything on its own in the background?

A: It does, according to its Claude Marketplace listing. Besides the help desk agent that answers employee requests, Serval has background agents whose aim is to fix problems before they become tickets. These agents find issues in a customer's environment, trace the root causes, and draft remediations. The listing's wording is that they draft remediations, so the output it describes is a proposed fix. Serval is an AI-native service management platform powered by Claude, built for IT and enterprise service teams, and this background work is one of the capabilities it lists alongside plain-language workflow building and chat-based request handling.